**Traffic-shaping flags in MCP Inspector load testing**

Several `--load-*` flags shape the traffic of an MCP Inspector load test, and each requires `--load`. `--load-args-file` and `--load-args-random`, along with placeholders in argument values, vary the arguments. `--load-scenario` covers scenarios, and `--load-open-loop` covers open loop. Stepped and ramped load uses five flags: `--load-steps`, `--load-ramp`, `--load-step-by`, `--load-step-duration` and `--load-stop-on-breach`.